`claude.exe`, the Claude Code helper bundled with Claude Desktop on Windows, got a different signing certificate in v2.42304.0 (2026-10-15). It is now signed with the renewed certificate that the app and its installer have used since v2.37337.1. Administrators whose rules hold the certificate itself, such as a Microsoft Defender certificate indicator, need to add the new certificate beside the old one.